The cache probe pattern for Claude API prompt caching has four steps: take one representative request, send it twice byte-identical, print the four usage meters for both responses, and exit non-zero when the second shows no cache reads. In this Python sketch, `build_request` and `send` are the project's own functions, and `send` returns the usage meters as a dict.

```python
import sys

METERS = ("input_tokens", "cache_creation_input_tokens",
          "cache_read_input_tokens", "output_tokens")

request = build_request()
first = send(request)
second = send(request)

for label, usage in (("first", first), ("second", second)):
    for meter in METERS:
        print(label, meter, usage[meter])

if second["cache_read_input_tokens"] == 0:
    sys.exit(1)
```

Each run spends real tokens and may execute the project's tools.